**The mistake nobody sees**

A Claude tier that never gets tested leaves no failed run and no warning, even if it would have been the cheapest acceptable option. Its sole chance of recovery is the extension trigger, which can fire after the top row's low-effort cell fails. Testing an unneeded tier, by contrast, costs one run at that tier's lowest price, and a miss rules out that effort level for lower tiers. The cost-plausibility screen is one-sided for this reason and resolves uncertainty in favor of inclusion.